**NextOS lists the US and UK among its jurisdictions, so I assume I can pull American and British court decisions with it too?**

That assumption is mistaken. The case law covered by the Aptus.AI - NextOS plugin is that of Italy and the Court of Justice of the EU. The US and the UK appear in its Claude marketplace listing among the other jurisdictions, along with France, San Marino, Hong Kong and Singapore, for which it offers legislation and regulatory sources. Court rulings have a narrower stated scope, so a ruling lookup should concern Italian case law or a decision of the Court of Justice of the EU.